**From seven case studies to hundreds**

Seven case-study files are a small read, but a real sales library can run to hundreds, and only two of them end up in a proposal. Loading the whole collection into the agent that writes the proposal would put all of that text in its context. The Claude Cookbook's sales-proposal recipe for Claude Managed Agents (beta) avoids this by assigning the library to a dedicated subagent, the case-study picker, so the coordinator agent's context stays clear of it.